Claude Managed Agents webhooks travel in one direction, from Anthropic to you, and report on session and vault state. The term does not include webhooks that a third party sends you in order to trigger a session. A GitHub push handler that calls `sessions.create()` is an example of that second kind: it is ordinary application code on your side, with no Anthropic-specific wire format.